A family office analyst notices that the ledger lists a few oddly named tokens nobody remembers buying, and the outside check shows no trace of them. He worries that assets have disappeared.

The tres-asset-balance-validation skill, part of the TRES Finance plugin for Claude Code, marks such assets with a grey "Missing" badge, which means the asset is in TRES but was not found in DeBank. According to the skill, these are typically spam or airdrop tokens, such as HEX or ASCZBR, that DeBank filters out.

The word is "typically", so this describes the usual cause and not every case. The analyst can use the Missing button in the HTML report's filter bar to list these assets and see whether they look like spam or airdrops.